**Self-test: toolset entries and tool names in Claude Managed Agents**

These questions concern the beta Claude Managed Agents API. Its built-in tools are enabled through the `agent_toolset_20260401` toolset, whose `configs` array holds per-tool settings.

```json
{
  "type": "agent_toolset_20260401",
  "configs": [
    { "name": "web_fetch", "enabled": false }
  ]
}
```

**1. The inner entry has no `type`. Is the request valid?**
Yes. The server works out `type` from `name` (`Type` and `Name` in C# and Go). Entries limited to `name`, `enabled` and `permission_policy` are accepted whether `type` is sent or not.

**2. Will the response show the entry without `type` too?**
No. Responses always include it.

**3. How do the SDKs type that entry?**
As a union discriminated by `type`, with one member per built-in tool. In an SDK that expects typed values in place of plain dictionaries or hashes, the union is the element type of `configs` (`Configs` in C# and Go), and you construct each entry from the member type for its tool. The serialized JSON is unchanged by this typing.

**4. The team wants `web_fetch` limited, not switched off. Where does that go?**
In the same array. The `web_search` and `web_fetch` entries accept domain lists, a cap on fetched content and a search location. On Amazon Bedrock the question doesn't arise, because those two tools aren't available there.

**5. Can the team define a custom tool, run by its own code, and call it `web_fetch`?**
No. A new custom tool whose name matches a built-in agent tool returns a 400 error, as does one beginning with `mcp__` or `ant__`.